List Slack Channels, the beta Claude Tag endpoint at `GET /v1/organizations/claude_tag/slack_channels` in the Claude API, treats one kind of workspace specially. If the organization owns the requested Slack workspace only through a Slack Enterprise Grid, the endpoint responds with HTTP 404. That status lasts until the workspace is set up. The condition applies where the Enterprise Grid is the sole route by which the organization owns the workspace.